**Autocomplete shows no `NotFoundError` in my Go project**

*I read that Claude API SDKs want you to catch the most specific error class first. In Go I can't find those classes. Outdated install?*

Your install isn't the cause. The most-specific-first chain applies to SDKs such as Python, TypeScript and Java, but Go works differently. The Go SDK hands back one type, `*anthropic.Error`, for every non-2xx response, so a 404 and a 429 have the same Go type and there are no per-status classes to put in order. The distinction lives in the `StatusCode` field:

```go
var apierr *anthropic.Error
if errors.As(err, &apierr) {
    switch apierr.StatusCode {
    case 404:
        // bad model ID / resource
    case 429:
        // back off and retry
    }
}
```